# Before and after: flattening a video render call in the Claude Messages API

A developer wants to continue a conversation on a model that lacks async tool support and gets the 400 error `does not support async tools`. Deleting the wait tool alone would not help, because a request uses async tools if it has the wait tool, a running result (`status: "running"` on a `tool_result`), or a late result (one that follows an earlier result of the same call). The async call must become an ordinary call with one final result, and the wait tool must go.

**Before:**

| Index | Role | Content |
|---|---|---|
| 0 | user | Request for a render |
| 1 | assistant | Call to custom tool `render_video` |
| 2 | user | Running result: "Render in progress" |
| 3 | assistant | Reply to the user |
| 4 | user | Late result with the file location |

**Edits:**

1. The call has already ended. A call still running would need its final result, or the developer would end it.
2. Message 2 becomes a single final result holding the file location, without the "in progress" text.
3. The late result is removed, and message 4, now empty, is dropped.
4. `messages` now end with Claude's response, so a new `user` message follows it.
5. The wait tool leaves `tools`, along with any `tool_addition` or `tool_removal` block that refers to it. Earlier wait calls and their results could stay.

On a message thread, the developer would edit their own copy and replay it in a new create request.

**Cost.** The message edits alone would invalidate the prompt cache from message 2 onward. Removing the wait tool invalidates it from the start. If responses have thinking blocks, the edits can also fail the prefix check.